A data analyst wants Claude Code to stop giving up on slow requests altogether. Her plan is to remove the time limit so that every kind of request can wait as long as it needs.

The relevant variable is `API_TIMEOUT_MS`, the time in milliseconds that each API request attempt has to receive its response headers. Setting it to `0` removes that limit, and this requires Claude Code v2.1.305 or later. It does not free non-streaming requests: with `0`, a non-streaming attempt still times out after 300 seconds in a local session.

A positive value works differently, since each attempt at a non-streaming request has to finish within it. If her slow requests are non-streaming and need more than 300 seconds, a large positive number gives them the room that `0` does not:

```bash
export API_TIMEOUT_MS="1200000"
claude
```